# Self-test: setting up the Anthropic Java SDK

Answer each question before reading the response beneath it.

**1. Which three Maven coordinates add the Anthropic Java SDK to a project?**

```xml
<dependency>
    <groupId>com.anthropic</groupId>
    <artifactId>anthropic-java</artifactId>
    <version>3.27.0</version>
</dependency>
```

**2. An application already has its API key as a string. How does it create a client without relying on system properties or environment variables?**

It uses the client builder and sets the key by hand:

```java
AnthropicClient client = AnthropicOkHttpClient.builder()
    .apiKey("my-anthropic-api-key")
    .build();
```

**3. That key turns out to be a service account key scoped to the organization. What else do its requests carry?**

The ID of the workspace, in a request header named `anthropic-workspace-id`. An organization-scoped personal key has the same requirement.

**4. A published Anthropic example starts with `void main()` and has no enclosing class. Is it incomplete?**

No. Anthropic writes its Java examples as compact source files for JDK 25, where a bare `void main()` is the entry point and `IO.println()` prints.

**5. How is such an example made to compile on a JDK older than 25?**

Wrap the body in a class with the traditional `public static void main(String[] args)` method, and write `System.out.println(...)` wherever the example has `IO.println(...)`. The SDK calls need no edits, because they are identical on every JDK that the SDK supports, which means Java 8 and later.